**Q: My understanding is that Anthropic wants life sciences companies to deal with governance before they start piloting AI. Do I have the order right?**

You do. In the three-step approach that Anthropic sets out in its Enterprise AI Transformation Guide for Life Sciences, governance belongs to the first step, called "Lay the foundation." Organizations begin there by building a solid base with three parts: strategy, stakeholder alignment, and governance. Pilots come next, in the second step, "Launch a pilot," and expansion of successful pilots across the business follows in the third step, "Scale impact." Anthropic says that it developed this approach while working alongside its customers.